`[verify]` tags are markers that the `/ai-inventory` skill, part of the ai-governance-legal plugin in Anthropic's claude-for-legal repository, attaches to its EU AI Act analysis. The skill tells Claude not to strip them from outputs and says of them: "They are not hedging — they are the point." In an inventory record, the tag follows the stated basis for a system's risk tier:

```yaml
tier_basis: "Annex III(4)(a) — employment, recruitment selection [verify against current AI Act text]"
```